**Building on the Linux side of a Windows laptop**

Priya writes a backend service on a Windows laptop, but the project targets Linux. Her compilers and scripts are installed in an Ubuntu distribution under WSL 2, the Windows Subsystem for Linux. When she asks a coding assistant to run the build, she wants it to use those Linux tools and not whatever Windows happens to have.

Claude Code Desktop handles this with a WSL session. On Windows, the Code tab can run a session inside a WSL 2 distribution in place of Windows itself. The session's Claude Code process executes in the distribution, and so do its tools and git. Claude therefore works with Ubuntu's Linux toolchain and with native Linux paths such as `/home/you/project`, which is the environment Priya's project targets. She picks her Ubuntu distribution when she starts the new session. WSL 1 isn't supported.